The thinking configuration of a Claude API request is set in the Java SDK by `.thinking(...)` on `MessageCreateParams.Builder`, and the call may be skipped. What skipping it means is decided by the model:

| Model | Result with no `.thinking(...)` call |
|---|---|
| Claude Opus 4.7, Claude Opus 4.8 | No thinking |
| Claude Opus 5 | Adaptive thinking, which is on by default |
| Claude Opus 5.5, Claude Opus 5.6, Claude Sonnet 5.6 | Thinking, which is always on |

In adaptive thinking, Claude chooses dynamically when to think and how much.